**I administer a fleet where developers work in the Code tab of Claude Desktop. How do I tag their local sessions with a department and our own service name in OpenTelemetry?**

Put `OTEL_RESOURCE_ATTRIBUTES` (custom attributes), `OTEL_SERVICE_NAME` (the service name) or both in the `env` block of a Claude Code MDM policy or managed settings file:

```json
{
  "env": {
    "OTEL_RESOURCE_ATTRIBUTES": "department=engineering",
    "OTEL_SERVICE_NAME": "engineering-claude-code"
  }
}
```

Local Code tab sessions pick up these two variables only when two conditions hold together. First, the policy or file must not set the `policyHelper` key. Second, your developers must be on Claude Desktop v4.20458.0 or later and use it with a Claude account.